The Claude product overview page from Anthropic includes several illustrative demos, labeled "Opus High," in which Claude asks a clarifying question before acting on an ambiguous request. Told to roll the H2 budget with the new headcount plan, it finds v2 and v3 in the folder and asks "Which is the plan of record?" Asked about a call with Meridian, it notes that the CRM holds three Meridians. Asked for the Northfield QBR (quarterly business review), it checks which quarter is meant and whose exec team the review is for.